**How does server-side compaction interact with a Claude task budget? Does summarizing the context mid-task give the tokens back?**

It doesn't. Task budgets (beta, header `task-budgets-2026-03-13`) cover one agentic turn: everything Claude does for one user message that carries no tool results. When server-side compaction happens during the turn, the budget is not reset, and whatever the turn consumed beforehand still counts against it.

Tokens from before the turn are handled differently. They do not count, even if a compaction at the start of the turn summarizes them. Today that exclusion is limited to the budget carried across a server-side compaction. History from earlier turns that remains in the context is still counted by the countdown.